**"File rewinding is not enabled": when it occurs**

"File rewinding is not enabled" is the error for a non-interactive rewind attempted without file checkpointing, the feature that tracks file changes so they can be restored. It appears in two situations. One is running the bare Claude Code CLI as `claude -p` with `--rewind-files`. The other is running a Claude Agent SDK session whose options don't enable checkpointing through `enable_file_checkpointing` (Python) or `enableFileCheckpointing` (TypeScript), and this includes a resumed session.